A property management startup runs two long agents on Claude Fable 5. One reorganizes photo archives and reports roughly how far along it is. The other drafts tenant notices that staff copy out while it keeps working, and it answers their questions along the way. The team is debating whether both need a special channel for mid-task messages.

Only the second clearly does. A `send_to_user` tool, a client-side tool that displays a message exactly as written without ending the agent's turn, belongs wherever the user experience depends on delivering content or direct user interactions verbatim mid-task. Tenant notices and direct answers meet that test.

The archive agent only narrates routine progress, and for such agents the model's own summaries are typically adequate. The team adds the tool, with a system prompt instruction to use it, to the notice-drafting agent alone.